**`tool_use_id` and `custom_tool_use_id` for calls from run threads**

`tool_use_id` and `custom_tool_use_id` link your answer to a tool call or confirmation in Claude Managed Agents (beta); set them to the event's `id`. Calls from a workflow run's threads arrive on the primary stream, and `session_thread_id` names the thread. Reply on arrival. The session can stay `running` while the run's other threads work, so don't wait for `session.status_idle`. In Python, for an allowed `agent.custom_tool_use` event, with `call_tool` as your own function:

```python
result = call_tool(event.name, event.input)
client.beta.sessions.events.send(
    session_id,
    events=[
        {
            "type": "user.custom_tool_result",
            "custom_tool_use_id": event.id,
            "content": [{"type": "text", "text": result}],
        },
    ],
)
```